Three things are already known to an Anthropic sales rep who picks up an escalated inbound buyer, according to Carl Johnson's article of September 30, 2026: the customer's needs, what the customer has been told so far, and how Anthropic can best help. Johnson, who is a sales development leader at the company, explained that the full conversation details travel with the buyer at hand-off. The system that holds that earlier conversation and passes it along is Anthropic's buying agent, which is powered by Claude and built on Claude Managed Agents (beta).